**The memory ID**

A memory's ID, the `id` field with a value such as `mem_011CZkZ9X2dpNyB6YbtxvB6e`, is what you pass to retrieve, update or delete that memory in a memory store. A memory is a text document stored at a path, and its ID stays the same when the path changes. The beta Claude API endpoint List Memories (`GET /v1/memory_stores/{memory_store_id}/memories`) includes the ID on each `memory` object it returns.